Samir, a computer science student, wants to use Claude Code cloud sessions for a class project on GitHub. He half remembers setting up the GitHub side last term and can't tell whether it is still in place or still working.

The Claude Code 2.1.282 changelog added a way to check for cloud sessions: Claude GitHub App status, found under Settings › Connectors › GitHub. It shows whether the app is installed and whether it is reachable for the user's account. Alongside the status are steps to connect, install or reconnect.

Samir opens Settings › Connectors › GitHub and reads the status for his account. If the Claude GitHub App is not installed, he follows the install steps; if his earlier connection needs restoring, he follows the reconnect steps.